**Three ways to make Claude Code plan first**

To have Claude investigate and write up a proposal before it gets to work, you can put `/plan` at the start of one prompt or press `Shift+Tab`. Both put a Claude Code session into plan mode, except in a session where `/plan` opens a sidebar (possible from v2.1.346, in a fullscreen-mode session at least 110 columns wide). The third route is to set the permission mode on the command line, by launching with `claude --permission-mode plan`.